**`permission_policy` in `tools.memory_toolset_20261030`**

`permission_policy` is the permission policy for tool execution, and it appears in two places within the memory toolset of the `anthropic_beta_bedrock_agent` data source: under `configs` and under `default_config`. That data source, in the public beta Anthropic Terraform provider, reads a Managed Agents agent on Amazon Bedrock. In both places the policy has three read-only nested attributes, `always_allow`, `always_ask` and `auto`. The schema lists no fields inside any of them.

```text
tools.memory_toolset_20261030.configs.permission_policy
tools.memory_toolset_20261030.default_config.permission_policy
  always_allow
  always_ask
  auto
```